**Project instructions in Claude Cowork**

Project instructions work like global instructions, the brief Claude references in every Claude Cowork session, but they are scoped to a single project, which is a workspace for one stream of work. An example reads: "This project is for our weekly transformation team meetings. The purpose is to gather data from across the organization and distill it into a slide deck each week."